# Worked example: tracing a `U+FFFD` that blocks a Claude Code artifact

Suppose you wrote an HTML page yourself and ask Claude, in Claude Code, to publish it as an artifact. The Artifact tool result comes back with:

```text
file_path: the source file has the replacement character U+FFFD at line 12, column 40, usually left where an earlier edit or paste lost a character. Replace it with the intended text (in HTML, write an intended U+FFFD as &#xFFFD;), then publish again. Nothing was published.
```

**Reading the message.** Claude Code checks the file before any upload. It refuses when the bytes don't decode as text, and also when the text already holds the replacement character `U+FFFD`. The line and column mark the first position to fix. A count such as `(+2 more)` after the position would mean further positions follow.

**Finding the origin.** An edit, a paste or a conversion can lose a character. Older Claude Code versions are one possible cause. Before v2.1.296, Edit and NotebookEdit went ahead with edits to files that weren't valid UTF-8 and saved each undecodable byte as `U+FFFD`. Before v2.1.299, Write could replace such a file and save it as UTF-8. If you still run one of those versions, update Claude Code.

**Repairing the file.** Usually you do nothing, since Claude rewrites the file and publishes again. Because you wrote this file, the advice is to save it again as UTF-8 and put the lost character back wherever `U+FFFD` appears.

**Keeping a deliberate one.** If the character at line 12 is meant to be visible on the page, write it as `&#xFFFD;` in the HTML. The literal character causes the refusal whether or not it is intentional.